The launch checklist for a vulnerability-reporting service covers creating a record per customer, sending its ID on each request, and handing out enrollment links. All of the service's traffic goes to Claude Models on Google Cloud (Google managed). A reviewer asks whether customers' approved programs will work on day one.

One item is missing. A platform that sends user profile IDs to Claude Models on Google Cloud (Google managed) or to Amazon Bedrock also has to link its own Google Cloud projects or AWS accounts. Without that link, Anthropic can't tie the IDs on the requests to the platform's user profiles, and the programs that apply to a user profile don't take effect on those requests.

The link is started under **Linked accounts** in Anthropic's Verification Portal. The platform can't undo it itself, and linking can change the project's access.